A video-subtitling service hands each job to a session in Claude Managed Agents, Anthropic's beta harness for running Claude as an autonomous agent. To keep its dashboard current, a background script asks the API about every session again and again, and most of those checks find nothing new.

Webhooks are the better fit: the service subscribes to events and gets notified, so it can drop the repeated checking. Claude Managed Agents has supported webhooks since May 6, 2026. The event types include session lifecycle events, which are the ones this dashboard cares about. They also include lifecycle events for vaults, which hold the credentials agents authenticate with. If the service later moves to Claude Platform on AWS, Managed Agents webhooks have been available there since May 29, 2026.